**What the GitHub App for the pr-review-crew hard gate needs**

To let your own GitHub App set the approval check in Anthropic's pr-review-crew quickstart, make an App with two permissions, checks write and pull requests read, and install it. Its credentials are kept where only the default branch can use them, in an environment called `crew-gate`. There the App's id is stored as the secret `CREW_APP_ID` and its key as the secret `CREW_APP_KEY`. The App's slug is not stored as a secret; it is set in the variable `CREW_APP_SLUG`. This setup serves the quickstart's hard gate, `gate.yml`.